Custom tools in Claude Managed Agents (beta) are tools that the developer defines, alongside the built-in ones. Claude does not execute them. The developer's application runs each custom tool separately and sends the result back, and Claude uses that result to carry on with the task. Tools hosted on an MCP server take a different route: they reach the agent through the MCP connector rather than being declared as custom tools.